**How a Claude connector gets the checkmark**

A developer looking for an application form for the checkmark in Claude's Connectors Directory won't find one, because no separate application exists. Submitted servers are approved as Community connectors by default. From there, an automatic assessment determines escalation: Anthropic may move listings flagged as highly useful to Claude users into a slower, higher-touch process in which each tool gets a functional test from reviewers. That process is called Verified review, and it is the path to the Verified label.